**Worked example: choosing and launching a first Claude Cowork workflow**

Nicole Judson, Influencer Marketing Manager at Miro, managed nearly 90 influencers across three events and wanted all their content live within 48 hours. With Claude Cowork, Anthropic's product for autonomous knowledge work, she built the Influencer Content Reviewer, which takes a first pass on a script or caption alongside the event brief. Her account to Anthropic shows three choices.

**The task.** Content review was the job she dreaded most: heavy in volume, tedious and low in creative reward. She said that is exactly where Cowork delivered, and she advises newcomers to choose the same way and pass over whatever merely sounds most impressive. Her colleague Kate Hostetler, Senior Product Marketing Manager, reported a matching pattern across Miro. Teams do well when they start from a real problem, typically the repetitive one that consumes their day, because the payoff there is obvious and adoption lasts.

**The launch.** Judson involved the people who would actually use the workflow in setting it up. She walked her team through the project in a recorded Miro talktrack, and they tried it on mock content before it went live. Her explanation was, "Adoption happens when people see a tool solving a real problem from someone they trust."

**The upkeep.** She cautioned against treating a workflow as something to set and forget. "The output is only as good as the context you give it, and that takes some iteration to get right," she said.

Judson reported that the reviewer cut review time in half. At Miro's Canvas 2025 event, 64% of influencer content was live within 48 hours, and the three Canvas 2026 events averaged 99% after Cowork was implemented.